# Questions and Answers on Claude Code 2.1.218 (July 22, 2026)

**Did Claude still start `/deep-research` by itself?**
It did not. From this release, `/deep-research` started only on manual invocation.

**Which values counted as booleans in skill and plugin frontmatter?**
Frontmatter is the metadata block at the top of a file. Besides `true` and `false`, Claude Code began accepting `yes`, `no`, `on`, `off`, `1` and `0`. Matching ignored case, so `YES` and `Off` were valid too.

**Why would an agent called `docs:writer` be refused?**
Agent markdown files started rejecting any agent name with a `:` in it, since that character is reserved for plugin namespacing. Renaming the agent without the colon resolved the problem.

**What happened to unproven Bash commands in plan mode?**
When plan mode was combined with auto, a Bash command that the static analyzer could not prove read-only no longer led to a prompt. The auto-mode classifier, which evaluates permission questions in auto mode, judged the command instead.

**Were other dialogs affected in auto mode?**
Three were. The checks for dangerous rm commands, for a background `&` and for suspicious Windows paths stopped opening permission dialogs, and the classifier adjudicated them.

**What changed for screen-reader users?**
In `--ax-screen-reader` mode, deleting a word or a line produced an announcement of the deleted text. The supported keys were `Option+Delete`, `Ctrl+W`, `Cmd+Backspace`, `Ctrl+U` and `Ctrl+K`.